A crossword publisher gave its puzzle-editing agent a budget and an approval step. Sandbox code also calls the Claude API with a key from a syndication partner whose organization the publisher approved. The editor expects the cap and the approvals to cover those calls.

They don't. On Claude Managed Agents (beta), a trusted organization is one whose credentials are allowed to work in your sandboxes, and calls made with those credentials sit outside the agent's tool settings, approvals and budget. They also follow the trusted organization's data retention, encryption and region settings, so the partner's configuration is the one to ask about. If the agent needs the result mid-session, the publisher can move the call out of the `limited` cloud sandbox and into a narrow custom tool that its own application runs and whose input it checks.